A developer setting up quality tests for a Claude-based code-review bot dislikes long open-ended questionnaires and prefers picking from proposals. The `/claude-api build-eval` command of the `claude-api` skill asks for decisions through the `AskUserQuestion` tool, which presents structured multiple-choice questions.

One call batches up to four related questions, each with two to four concrete options. Claude lists its recommendation first, labelled "(Recommended)". The tool automatically appends a free-text "Other" option, so Claude does not add its own, and the developer can type an answer when no listed choice suits the bot. Grader type and the origin of the inputs could arrive together in a single call, for example.

The tool may be unavailable in headless runs. In that case Claude falls back to asking one short question at a time.